# What to try, in order, when one Claude model feels too slow or too costly

Several single-model levers on Claude Platform come before any second model. Work down this list and stop when the score and the bill are acceptable.

1. **Sweep effort.** Run your tasks on the current model at several effort levels and plot score against spend. Most workloads end at this step.

2. **If waiting time is the complaint and a small score loss is tolerable, add a clock.** Tell the agent that time matters and show it the elapsed time. This reduces both time and cost but can lose a few points. Gains depend on the workload. For a single Claude Opus 5.5 agent at `medium` effort, Anthropic measured 47% less time and 60% less cost on the typical DRACO research task. The typical task took 14% less time on HLE and 7% less on an internal physics set. Dropping effort to `low` went further on time and cost and gave up more score, so compare the two.

3. **If you would rather pay for speed, use fast mode.** Set `speed: "fast"` on Claude Fable 5.2 or Claude Opus 5.5. Output tokens per second rise by up to 2.5x, and token prices are double the standard rate.

4. **If the sweep shows a quality gap, price the stronger model alone at low effort.** That figure may settle the matter without any new architecture.

5. **Consider a two-model pairing last.** Build one only if it beats the single model's whole curve of score against spend. Beating one point on that curve is not enough.